**Editing an All except list**

**All except** is a value of the **Workspaces** option on a Claude Platform on AWS telemetry destination. Its list is changed through `UpdateAccountTelemetryDestination`, the account-scoped IAM action for `POST /v1/organizations/telemetry_destinations/{id}`. `AddTelemetryDestinationWorkspace` and `RemoveTelemetryDestinationWorkspace` play no part here, because they apply only when the option is **Selected**. The update action should be held only by principals trusted with all of the organization's telemetry.